The hookify example rule `block-dangerous-rm`, from the anthropics/claude-plugins-official GitHub repository, is configured through YAML frontmatter, the block of settings between `---` lines at the top of its markdown file. Five fields make up that frontmatter: `name`, `enabled`, `event`, `pattern` and `action`.

```yaml
---
name: block-dangerous-rm
enabled: true
event: bash
pattern: rm\s+-rf
action: block
---
```